# Platforms and gateways in the MCP Extension Support Matrix

The Model Context Protocol (MCP) Extension Support Matrix is a community-maintained record of which MCP clients implement which official extensions. It sorts its entries into four groups: host applications, developer tools, frameworks and SDKs, and platforms and gateways. The last group holds platforms that manage or route connections between MCP clients and MCP servers. That role sets them apart from host applications, such as chat assistants, IDEs and coding agents, where people use MCP servers directly.

Four products appear under platforms and gateways:

- Archestra.AI
- agentgateway
- ToolHive
- Kody

Each row has one column per extension: MCP Apps, Client Credentials, Enterprise Auth, Skills, Tasks and Events. The Events column has its own reading rule. The Events extension (`io.modelcontextprotocol/events`) lets a client subscribe to upstream events and receive them in one of three delivery modes, which are poll, push and webhook. A check in that column means the client handles all three modes. An entry that spells out mode names is a limit, and the client supports the named modes and no others.

Kody's row shows the rule at work. Its Events cell reads "Poll, webhook", so the matrix credits Kody with two of the three modes and not with push. The same convention applies in the other groups. Among host applications, Claude Code is listed with poll and push, which leaves webhook out, and ChatGPT is listed with webhook alone.

Because the community keeps the matrix up to date, an entry can be inaccurate, and corrections are made by pull request.